# Troubleshooting: self-hosted runner exits over its base directory

**Applies to:** runners in Claude Code self-hosted environments (public beta, Team and Enterprise plans). A runner is the `claude self-hosted-runner` process that executes cloud sessions on your infrastructure.

**Symptom.** The runner exits during startup, and the file passed to `--log-file` says nothing about why.

**Where the message is.** Both base directory failures are printed to stderr before the runner opens `--log-file`. Read the terminal, or your platform's container logs, to find them.

**Message 1: `cannot create or write to base directory`.** The runner was unable to create or write to the path set by `--base-dir`, which is `/workspace` unless you change it. Either correct the directory's ownership, or give the flag a path the runner can write to:

```bash
claude self-hosted-runner --environment-secret-file /etc/claude/environment-secret --base-dir '<writable-dir>'
```

Replace `<writable-dir>` with the real path.

**Message 2: `[runner:fatal]` reporting that the base directory check timed out.** Permissions are the wrong thing to investigate here. A timeout means the directory sits on an NFS or CSI mount that has hung, so examine the health of the mount.

**Older runners.** The startup check did not exist before v2.1.225. On those versions an unwritable base directory didn't stop the runner, and the damage appeared later, as sessions that failed after being picked up. If you operate a runner older than v2.1.225 and its sessions fail after pickup, test whether the base directory is writable even though no startup message points to it.